Tomasz leads the HR function at a manufacturer and assumes that Anthropic's agent tools are meant for programmers. Before he pitches one to his own department, he wants evidence that non-technical staff actually use them.

Anthropic reported on April 9, 2026 that the vast majority of Claude Cowork usage came from outside engineering teams. The company compared this to an earlier shift: Claude Code had helped developers move from handing Claude questions to handing it whole tasks. With Claude Cowork, Anthropic said it was seeing the same pattern across the entire organization. For Tomasz, the point is that the move from asking questions to delegating full tasks was, by Anthropic's account, happening mostly in departments other than engineering. This is Anthropic's own observation of usage as of that date.